Two things separate Anthropic's pair of 5.2 models, and neither is capability: one is availability and the other is rate limits. Everything about forming a request carries over, so a developer who has learned the request rules and thinking block handling for one model already knows them for the other. The generally accessible model on the Claude API is Claude Fable 5.2, with the ID `claude-fable-5-2`. Its counterpart for verified organizations is Claude Mythos 5.2, with the ID `claude-mythos-5-2`.